Each consultation through the Claude API's beta advisor tool has the advisor model read the conversation transcript. To cache that transcript from one advisor call to the next within a single conversation, change the tool entry in the Messages API request's `tools` array. The JSON below uses `claude-opus-5-6` as the advisor, an `ephemeral` type and a `ttl` of `5m`, and the field that enables the behavior is `caching`.

```json
{"type": "advisor_20260301", "name": "advisor", "model": "claude-opus-5-6", "caching": {"type": "ephemeral", "ttl": "5m"}}
```